**A stuck stream that never times out**

During an eval that streams responses from the Claude API, a worker can stay occupied by one case even though an inactivity timer is set. The connection has hung, yet it keeps sending keepalives, so the timer never sees silence. Watching the stream for signs of life cannot free that worker. The harness has to measure elapsed time for the whole case and stop it at a fixed bound, which is the hard per-case wall-clock ceiling.